The Claude Desktop `.pkg` should be deployed over an earlier install on a Mac while Claude Desktop isn't running. This applies to third-party (3P) deployments that push version 7.37095.0 or later through MDM (mobile device management). If an install does land while the app is open, have people quit and reopen Claude Desktop soon afterward, or click **Relaunch to update** where it shows.